The sampling parameters `temperature`, `top_p`, and `top_k` cannot be set to non-default values on Claude Opus 4.8. A request that gives any one of the three a non-default value gets a 400 error. Claude Opus 4.7 behaves the same way, so the restriction is not new for an application moving from Claude Opus 4.7 to Claude Opus 4.8.